An async tool loop is application code that calls the Claude Messages API directly and runs slow tools in the background. It is written by hand because the SDK's tool runner doesn't support async tools. A complete loop has four jobs: answering a slow call at once with a running result, holding `wait` calls (leaving them unanswered until a call finishes or a time limit passes), sending late results when work completes, and ending every call that it stops. It also continues when Claude ends its turn while a call is running. The request must use a model that supports async tools.